**What gives an item away, according to `k12-check-for-understanding`**

The output guidance of `k12-check-for-understanding`, a skill in Anthropic's anthropics/k12-teacher-skills repository that builds short math checks, defines when a figure's text description spoils an item. The giveaway is naming the property the question asks for: the count, the position, the identity or the comparison. By the skill's account, this happens whether or not the answer itself appears in the text. "Point C is 3 jumps from 0", for instance, does the counting in a question about which point is at 3/4.